**Troubleshooting: credentials and sign-in settings in the Claude connector portal**

These entries apply to remote MCP servers submitted to the Connectors Directory at claude.ai/directory/manage.

**"I can't find a place for a reviewer's test login."**
Credentials don't go in the portal. The Test & launch step asks you to confirm that you ran every tool yourself, using either MCP Inspector or a custom connector in Claude. Should your listing go to Verified review, a reviewer will ask for test access by email.

**"Then why does the portal accept a client ID and secret?"**
Those fields serve a different purpose. They belong to the Authentication step, where you enter your OAuth client's ID and secret if you want Anthropic to hold that client.

**"Anthropic-held client credentials can't be used for my listing."**
Look back at the Connection step. Choosing **URL pattern** under **Users connect to different URLs** rules out Anthropic-held client credentials.

**"A custom connection isn't allowed for my listing."**
The cause is again in Connection: **Multiple URLs** excludes a custom connection.

**"Most of my tools are public and a few need an account. Which setting fits?"**
Go to **How users authenticate** in the Authentication step. Under **Authentication requirement**, where you say whether users must sign in, choose **Required when the server asks**. That option is meant for a server that starts without sign-in and needs it only for certain tools. The way users sign in is a separate setting, **Authentication methods**.